"Multi-agent coordination patterns: Five approaches and when to use them," an Anthropic article from April 10, 2026, examines the mechanics and limitations of five patterns:

- Generator-verifier, for quality-critical output with explicit evaluation criteria
- Orchestrator-subagent, for clear task decomposition with bounded subtasks
- Agent teams, for parallel, independent, long-running subtasks
- Message bus, for event-driven pipelines with a growing agent ecosystem
- Shared-state, for collaborative work where agents build on each other's findings